`Files.createDirectories(Path.of("session_files", session.id()))` makes the target folder at the start of the Anthropic Java SDK routine that saves a Managed Agents session's files. The routine then lists the session's files through the beta API, walks the results with `autoPager()`, skips entries that are not downloadable, and writes each remaining file under its file ID.

```java
var outDir = Files.createDirectories(Path.of("session_files", session.id()));
var page = client.beta().files().list(FileListParams.builder()
    .scopeId(session.id())
    .addBeta("managed-agents-2026-04-01")
    .build());
for (var entry : page.autoPager()) {
    if (!entry.downloadable().orElse(false)) continue;
    try (var download = client.files().download(entry.id())) {
        Files.copy(download.body(), outDir.resolve(entry.id()), StandardCopyOption.REPLACE_EXISTING);
    }
}
```